**Limits of the appended-assistant retry form**

The appended-assistant form of a retry adds a refusal's partial response as an assistant message while redeeming a token in Claude's fallback credit beta (`fallback-credit-2026-07-01`). Two settings exclude it: `output_config.format`, and a forced `tool_choice` of `any` or `tool`. Using it anyway returns a 400 that starts `fallback_credit_token: the appended-assistant retry form is not available`. The fix is to resend the original request body without the assistant message, unless server tools also ran, in which case neither form redeems.